Lena builds a Claude Code plugin in her own repository. It relies on a capability that one of Claude Code's built-in extensions adds, and she wants accurate types for it even though her code lives far from that extension's source.

The built-in extensions are mods, plugins whose source sits in the `mods/` folder of anthropics/claude-code. A mod that adds a noun, a member of the engine's `$`, keeps the noun's types in its noun contract, the file `types/index.d.ts`.

Since Lena's plugin is outside that repository and depends on a mod's noun, she lists that mod under `dependencies` in her plugin's `plugin.json`. The engine then lays the mod's contract beside `claude-code/` in her plugin's `.claude-plugin/types` folder, so the mod's declared types are available to her plugin there.